# Code review: an alert rule for Claude API MCP and tool spans

The Python function below reads OpenTelemetry spans from the Claude API, already exported as dictionaries, and decides whether to alert.

```python
def should_alert(span):
    attrs = span["attributes"]
    if "rpc.status_code" in attrs:
        return True
    return attrs.get("error.type") == "tool_error"
```

**Comment 1: a returned error isn't always a failed step.** On an MCP client span (one per message the API sends to a Model Context Protocol server), `rpc.status_code` holds the `code` of a JSON-RPC error. A `server/discover` request keeps an unset status when the API goes on to connect with `initialize`, even though the server may have returned an error. Test for status `ERROR`.

**Comment 2: `tool_error` covers only part of tool span failures.** It marks a tool whose code raised an error or that returned an error result. A Messages API server tool reports its `error_code` instead, such as `max_uses_exceeded`. Managed Agents reports a failed MCP connection as `mcp_authentication_failed_error` or `mcp_connection_failed_error`, and a request that failed during the tool use supplies its own error type.

**Comment 3: MCP client spans follow a precedence order.** A JSON-RPC `code` like `-32602` wins, then the error type of a Messages API request that failed first, then `tool_error` for `tools/call` and related messages. Connection or tool-listing failures give `invalid_request_error` on the Messages API (`tool_error` when connecting for a tool use) and the two `mcp_…` values on Managed Agents.

**Comment 4: name the server.** MCP client spans offer `anthropic.mcp.server.name`, `mcp.method.name`, `server.address` and `server.port`.

```python
def alert_for(span):
    if span["status"] != "ERROR":
        return None
    keys = ("error.type", "mcp.method.name", "anthropic.mcp.server.name")
    return {k: span["attributes"].get(k) for k in keys}
```